**How accurate was the cookbook's moderation pipeline, and did the error mean rewriting rules?**

Anthropic's "Content policy enforcement with Claude" cookbook reports that its pipeline got 21 of 22 decisions right on the labeled samples across its three domains, which are ad creatives, product listings, and comments and reviews. The single miss was a borderline comment in which a new account linked its own blog, something that may or may not count as promotional. No rule rewrite is involved in the cookbook's fix. You sharpen one field description in the schema and leave the rules and the rule engine alone. The notebook `guide.ipynb` walks through why the miss happens.